**Our network is locked down, and Claude Desktop used to get by with an old Claude Code it already had. Now sessions won't start at all. Why?**

A minimum version was introduced. For third-party (3P) deployments, Claude Desktop v19.28495.1 (2026-12-15) stopped sessions from starting on a Claude Code older than 2.1.308 when the app can't download the current one. If the copy on the computer predates 2.1.308 and the download is blocked, the session doesn't start.

You have two ways out. Allow `downloads.claude.ai` on your network so that the app can fetch the current Claude Code, or, on macOS and Windows, use the offline installer.